**Handover notes for a Claude API account, dated September 12, 2024**

These notes are an invented example of one administrator passing a Claude API account to another, using what the Developer Console offered that week.

**Urgent item.** One internal summarizer still calls a Claude 1 model. Anthropic announced the deprecation of the Claude 1 models on September 4, 2024, eight days ago. Please schedule the move to another model.

**Where to see spending.** The Developer Console gained Usage and Cost tabs on June 27, 2024. They show API usage and billing broken down three ways: by dollar amount, by token count and by API key. The summarizer has its own key, so the per-key breakdown shows how much traffic it sends.

**Where to see limits.** A Rate Limits tab came out on the same June date. It displays the current API rate limits. Look there before raising the volume of any job.

**New this week.** Workspaces were added to the Developer Console on September 10, 2024. I have not set any up. The announcement listed four things that they allow, and each matches an open request:

1. Custom spend or rate limits: the research group wants a ceiling on its experiments.
2. Grouping of API keys: we hold eleven keys in one unsorted list.
3. Usage tracking by project: the product leads want figures for their own work.
4. Access control with user roles: two contractors start next month.

**Which tool for which job.** The three June tabs are for viewing usage, cost and rate limits. Workspaces are the feature for setting custom limits and controlling who has access.